**From what I remember, a prompt cache read is a flat 10% of input on every Claude model, so I skip looking it up. And batch discounts are documented somewhere separate, aren't they?**

Both points need correcting. The full price list on the Claude Platform Pricing page, https://platform.claude.com/docs/en/about-claude/pricing, includes prompt caching rates and batch discounts together, so a single page covers both.

The price of a cache read depends on the model. On Claude Mythos 5 it is $1 / MTok (per million tokens), which is 10% of the $10 base input price. It is 2.5% on Claude Fable 5.2, Claude Mythos 5.2, Claude Fable 5.1 and Claude Mythos 5.1, and 5% on Claude Opus 5.6, Claude Opus 5.5, Claude Sonnet 5.6 and Claude Sonnet 5.5. Batch API requests are 50% off.